**OpusClip's B2B revenue team before and after Claude Code**

Anthropic's case study of OpusClip states that, six months before it was written, no one on the ten-person B2B revenue team had written production code. Using Claude Code, that team came to build and maintain its own call intelligence, renewal automation and customer dashboards. The table compares the two periods as the case study reports them.

| Area | Before | With Claude Code |
|---|---|---|
| Sales call review | 5–10% of calls, reviewed manually | 100%, automated, with a structured coaching brief for every conversation |
| Renewal briefs | Hours of manual work per account | Minutes per account, fully automated and visible in HubSpot |
| ROI (return on investment) calculator | Weeks of failed internal attempts | Built in 60 minutes; unblocked 5 enterprise deals in the first month |

The earlier limits were largely a matter of time and scattered information. Franz-Josef Schrepf, Head of Enterprise Revenue and Partnerships, was responsible for six sales and customer success reps, yet by his account he could join perhaps two or three calls a week. Renewal prep meant screenshotting dashboards, downloading contracts, pulling transcripts and copying notes, with context divided among five or six tools.

The calculator came from a different kind of input than the call reviews. Schrepf supplied transcripts of internal meetings and asked Claude Code to design a tool for live sales calls. The result is a spreadsheet that the sales team uses daily.

One further result concerns dashboards. The team delivered a customer dashboard prototype containing real data in one week, which gave OpusClip's engineers time to build the production version.